The prefix check runs on Claude Fable 5.2 requests and confirms that a returned `thinking` block still follows the same `system` prompt, `tools` and messages it was written after. A block is valid only against that prefix. If any part was edited, the request gets a 400 error, and resending an identical body doesn't clear the error. Code that builds the `messages` array itself avoids the problem by only appending to history and by freezing `system` and `tools` for the session.